Product managers, analysts, and domain experts were already codifying their workflows for agents, Anthropic reported on January 22, 2026, even though they are not engineers. Anthropic attributes this to a deliberate design choice: the packages are made of files, which can go under Git version control, sit in Google Drive, and be passed around a team. The format built this way is Agent Skills, and one example folder looks like this:

```
brand-style-guidelines/
├── SKILL.md
├── docs.md
├── slide-decks.md
└── apply_template.py
```